**We have a huge population of transactions under one control. How does Anthropic's audit-support skill suggest picking a sample, and what's the downside?**

For transaction-level controls with large populations, the audit-support skill in Anthropic's finance plugin makes random selection the default method. Start by defining the population as all transactions subject to the control during the period. Number each item sequentially, then use a random number generator to choose the sample, making sure every item has equal probability. The advantages the skill cites are that the method is statistically valid, defensible and free of selection bias. It names two drawbacks: random selection may miss high-risk items, and it requires a complete population listing.